To ask for a summary of a PDF through the Claude API in C#, send a user message with two blocks: the document and a text instruction. When the PDF is a base64 string, there is no need to write the `"application/pdf"` value of `MediaType` or the `"base64"` value of `Type`. The `Base64PdfSource` class fills in both.

```csharp
var message = new UserMessageParam {
    Content = new List<ContentBlockParam> {
        new DocumentBlockParam { Source = new Base64PdfSource { Data = base64String } },
        new TextBlockParam { Text = "Summarize this PDF" },
    },
};
```